**Automatic resuming: four exclusions**

Automatic resuming, in which the Claude SDK continues paused Resumable Messages (beta) turns by itself, has four exclusions:

* It doesn't apply to token counting.
* It doesn't apply to the Message Batches API.
* It doesn't apply to requests where you set `thread` (`Thread` in C# and Go) without the thread helper.
* It doesn't work with the SDK's fallback middleware.

For threads, the thread helper is the route on which the SDK resumes a turn for you.